**Q: Why does `ant beta:sessions:events list` put me in a browsable view when I expected text in my scrollback?**

That view is the interactive explorer, which list commands in the `ant` CLI open by default when they run in a terminal. It is normal behavior. Passing `--format auto` overrides the explorer and has the results printed. To read the agent's messages from a Claude Managed Agents session this way:

```bash
ant beta:sessions:events list \
  --session-id session_01JZCh78XvmxJjiXVy3oSi7K \
  --type agent.message \
  --transform 'content.0.text' \
  --raw-output \
  --format auto
```

In this command, `--transform` selects the text of each message's first block and `--raw-output` prints it unquoted. The `--format auto` flag is the one that replaces the explorer.